**`jsonschema` struct tags in the Anthropic Go SDK**

The `jsonschema` tag on a Go struct field describes that field for a tool's input schema, the definition of the arguments Claude can pass to the tool. For tools used with the beta tool runner, the Anthropic Go SDK generates the schema automatically from these tags. Below, `json:"city"` names the field, and the `jsonschema` tag marks it as required and gives it the description "The city name".

```go
type GetWeatherInput struct {
    City string `json:"city" jsonschema:"required,description=The city name"`
}
```